**How `display` shapes streamed thinking**

`display` is the thinking setting that controls the contents of `thinking_delta` events in a Claude Messages API stream. Under `"summarized"`, the events carry a summary of the thinking. Under `"omitted"`, each `thinking` block still streams one or more of them, but the `thinking` string is empty in all of them. Either way, the block's last delta is a `signature_delta`, and its `signature` must stay with the block. This event comes from summarized mode:

```json
{
  "type": "content_block_delta",
  "index": 0,
  "delta": {"type": "thinking_delta", "thinking": "Let me solve this step by step..."}
}
```